# Design note: the many jobs of the Return key in Claude Docs

Return, labeled Enter on Windows keyboards, appears in more Claude Docs shortcuts than most keys. Its effect depends on what is selected and on which modifier keys are held.

**Return alone**

- With an object selected in a doc you can edit, Return moves into that object's controls.
- With a placeholder selected, Return adds a new line below it. A placeholder marks a section that Claude hasn't written yet in a doc it is still filling in. It looks like a line of text in square brackets, or an ellipsis (…) when it has no text yet. Backspace deletes a selected placeholder.
- In a comment box, Return posts the comment. Cmd+Return (Ctrl+Enter on Windows) does so as well.

**Shift+Return (Shift+Enter)** breaks a line. In the text it adds a new line within the same block, and in a comment box it adds a new line to the draft without posting. The comment box also accepts @ to mention someone and Escape to discard the draft or leave the box.

**Option+Return (Alt+Enter)** follows a reference. It opens a link, such as one made with Cmd+K (Ctrl+K). With a mention selected, it opens the mentioned doc or doc tab, a doc tab being one of the tabs inside a doc.

**Cmd+Option+Return (Ctrl+Alt+Enter)** collapses or expands a heading's section. The cursor must be in the heading, and the heading must have content under it.